What does an agent want back when it halts before using one of its built-in tools? The developer of a film festival's program compiler assumed it wanted output and began writing C# to produce some. With Claude Managed Agents (beta), a paused toolset call (`BetaManagedAgentsAgentToolUseEvent`) or a paused call to an MCP server (`BetaManagedAgentsAgentMcpToolUseEvent`) gets one reply from the client: a confirmation for `call.ID`. The client spots the pause by reading the event's evaluated permission and matching `"ask"` in a case guard.

```csharp
string? permission = e.EvaluatedPermission?.Raw();
switch (e.Value)
{
    case BetaManagedAgentsAgentToolUseEvent call when permission == "ask":
        await events.Send(session.ID, new()
        {
            Events = [new BetaManagedAgentsUserToolConfirmationEventParams
            {
                ToolUseID = call.ID,
                Result = Approve(call.Name, call.Input) ? "allow" : "deny",
            }],
        });
        break;
}
```

`e` is a stream item, `events` is `client.Beta.Sessions.Events`, and `Approve` is the developer's function, which should deny when nobody is watching. The MCP case uses the same guard.